**Has anyone tested Claude Opus 5.5 → Claude Sonnet 5.5 → Claude Opus 5.5 with different tool sets per model? Which request fails?**

It was observed on the Claude API on 2026-12-16, with each model given its own system prompt or tool set. With `prefix_mismatch_behavior` in `"error"` mode, where a prefix break rejects the request, that round trip returned a 400 on the return to Opus 5.5. A direct move from Sonnet 5.5 to Opus 5.5 returned a 400 on the switch itself. In both cases the failing item was Sonnet 5.5's `thinking` block, replayed under different `system` or `tools` than it was minted with.

In `"drop_block"` mode, only the other model's blocks were dropped. Sending both models identical `system` and `tools` avoids the break.